**Stop the old stack before extracting the new Compose release?**

*Question:* Upgrading self-hosted Claude Managed Agents on Docker Compose. I assume I shut everything down, then unpack?

*Answer:* Leave the old stack running for this step. Go to its Compose directory, the one holding its `docker-compose.yml`, and run:

```bash
releases="<directory>"
tar -xzf "$releases/<archive>.tar.gz" -C "$releases" &&
sh "$releases/<archive>/compose/keep-names.sh" && cp .env compose.config.yaml "$releases/<archive>/compose/"
```

Here `<directory>` is the full path of the permanent directory holding the new archive, and `<archive>` is the archive's file name without `.tar.gz`. The commands extract the release, run `keep-names.sh`, and copy your settings to the new Compose directory. That script writes your database and volume names into `.env`, which is how the new stack finds your data. If any command fails, resolve the error before you edit the new files.